Does the pre-meeting skill check some registry to see which of my systems are connected?

Not as the deciding test. The `/pre-meeting` skill in Anthropic's Claude for Financial Advisors plugin, which builds client review prep documents, has Claude treat its own tools as the check that decides. A system counts as connected and callable when its tools are in Claude's tool list or come back from a `ToolSearch` run on the system's own name. In a session that offers `ToolSearch`, a system's tools can be held back until that search loads them, so Claude searches by name for every source whose tools aren't already listed. In a session without `ToolSearch`, nothing is held back, and the tool list is every tool Claude has.